**Which platforms let me shrink a long conversation while using Claude message threads, and how?**

Message threads are in beta and limit your options here. They accept one form of threshold compaction, which is compaction that runs when the conversation reaches a token threshold. That support covers the Claude API, Claude Platform on AWS, and Claude in Microsoft Foundry. Threads don't support compaction on demand, and they don't support most context editing. If your application compacts at moments that it chooses, such as between tasks, that design doesn't carry over to threads. Weigh that limit against what threads offer, which is lower time to first token and no reduction in cost.